Check 7 of the code-modernization plugin's modernize-preflight command asks whether the legacy code in `legacy/$system` is protected from edits. It is read-only: Claude is told never to edit a settings file and never to suggest loosening a permission. It reads whichever of these exist: the project's `.claude/settings.json` and `.claude/settings.local.json`, and the user settings at `~/.claude/settings.json` (or `settings.json` in `CLAUDE_CONFIG_DIR`). Managed organization settings are not read, so a rule set there would not show up.